**Q: Our MCP server is multi-tenant, and our identity provider can't enforce one of the grant checks. Can we still accept grants from a self-hosted Claude Managed Agents deployment?**

Don't accept them yet. Either condition alone rules out accepting workload authorization grants, the JWTs that the deployment signs and trades for MCP server access tokens. The rule covers an authorization server that can't make one of the required checks (such as `typ`, `agent_id`, or `resource`), and it covers the case where the authorization server or the MCP server serves several tenants.

Your first step is to have the deployment's operator ask their Anthropic account team. Keycloak is the one exception for missing checks, because a dedicated Keycloak setup makes up for the ones it lacks.